Sofia manages a machine-learning team's GPU server. One contractor runs Claude there through a cloud vendor's account, and none of the team's centrally delivered rules take effect in those sessions.

Claude Code sessions that use another provider, such as Amazon Bedrock, don't fetch an organization's server-managed settings. To refuse such sessions, including Claude Desktop SSH sessions that run Claude Code on the server, Sofia sets this in the remote machine's managed settings:

```json
{
  "allowedProviders": ["anthropic"]
}
```

It goes in the machine's Claude Code mobile device management (MDM) policy if there is one, or else in its managed settings file. The key also applies when someone runs Claude Code in a terminal on that machine. She pairs it with `forceRemoteSettingsRefresh` set to `true`, which refuses sessions that can't fetch the settings. Sessions can still start if they use credentials that don't fetch her settings.